**Q: I saw OpenArt while browsing the Claude Marketplace. What is it listed as?**

OpenArt appears on the Claude Marketplace on claude.com, in the area for agents and products. Its listing labels it "AI video agent | Powered by Claude", meaning that the product is a video-making agent that runs on Anthropic's Claude. The stated purpose is a single line: "Plan and produce ads, series and brand films, from brief to final video." The scope it claims therefore covers both planning and production, starting from a written brief and ending with a completed video.